The same sentence can cost 20, 5 or 4 tokens (the numbered text chunks in which Claude usage is measured), depending on how finely a tokenizer chops it. For "The tokenizer rocks.", splitting by character gives 20 and makes processing slow and costly. Splitting by whole word gives 4, at the price of an enormous vocabulary that covers niche terms such as "tokenizer". The middle option yields 5 pieces, `[The] [ token] [izer] [ rocks] [.]`. These results illustrate the token size trade-off.